Six technicians in a factory's maintenance crew use Claude Desktop through the company's LLM gateway. Their credential helper, which prints the key that Claude Desktop authenticates with, gives all six the same key. Bilal, the administrator, worries that each technician will mistake the crew's total usage for a personal figure.

His concern is valid. Claude Desktop asks the gateway for limits with `GET /api/oauth/usage` and shows the result under **Settings > Usage** as that user's own. When a credential helper prints one key for several users, each of them would see the key's limits as theirs, so the gateway should answer `404` for that key.

The same status serves any case where the gateway wants to show no limits: answer `404` to the usage request. For staff with individual credentials, Bilal keeps answering `200` with that person's limits.